Latency, for generative AI and large language models such as the one Claude is based on, is the delay between submitting a prompt and receiving the generated output. Lower latency means faster responses, which is crucial for real-time applications, chatbots, and interactive experiences. It can be affected by model size, hardware capabilities, network conditions, and the complexity of both the prompt and the response.